**Watching traffic from an MCP server, I see something with method `notifications/message`. Is that a chat message meant for the model?**

It's a log entry. In the Model Context Protocol (MCP), `notifications/message` is the method of `LoggingMessageNotification`, a JSON-RPC notification that passes a log message from the server to the client. Its shape is:

```ts
interface LoggingMessageNotification {
  jsonrpc: "2.0";
  method: "notifications/message";
  params: LoggingMessageNotificationParams;
}
```

All three fields are required, including `params`, which holds the log content as a `LoggingMessageNotificationParams` object. Because it is a notification, it expects no response. Be aware that this logging notification is deprecated as of protocol version 2026-07-28.